**Q: Baseline is lower than I'd like. Which `/claude-api` command is for working the score up?**

Use `/claude-api hillclimb`. It is the claude-api skill's workflow for hill-climbing on an eval, meaning improving your Claude app against the score that the eval reports.

It comes after `/claude-api build-eval`, which leaves you with a reviewed input set, a validated grading method, a runnable script and a baseline number. Once those exist, and raising the score was your reason for wanting an eval, `hillclimb` is the next step. Other goals have their own workflows: `/claude-api cost-optimize` for spend, `/claude-api latency-optimize` for response time, and `/claude-api migrate` for a move to a newer model that you haven't made yet.